Setting `async_tools` to `{"type": "enabled"}` switches a Claude Managed Agents session to async tools, the mode in which the agent keeps working and answering messages while its tool calls run. The field goes in the request that creates the session, and it affects only that session. The feature is in beta on select models, so the request also needs the beta header `managed-agents-2026-04-01`.

The field in the session creation request looks like this:

```json
{
  "async_tools": {"type": "enabled"}
}
```